Rafael looks after CI for dozens of repositories and is tired of copying long-lived secrets into each one. He asks whether a workflow can prove its own identity and receive a temporary credential in return.

The Claude Code Base Action supports this through Workload Identity Federation, an alternative to a static API key or OAuth token. The work is split in two: the action fetches the workflow's GitHub OIDC token, and the Claude Code CLI exchanges that token for a short-lived access token. The job must have the `id-token: write` permission:

```yaml
permissions:
  contents: read
  id-token: write

steps:
  - name: Run Claude Code with workload identity federation
    uses: anthropics/claude-code-base-action@beta
    with:
      prompt: "Your prompt here"
      anthropic_federation_rule_id: fdrl_xxxxxxxxxxxx
      anthropic_organization_id: 00000000-0000-0000-0000-000000000000
      anthropic_service_account_id: svac_xxxxxxxxxxxx
```

Rafael leaves `anthropic_api_key` and `claude_code_oauth_token` out, because a static credential would take precedence over federation.